# Code review: a script that sets defaults on many plugin marketplaces

An administrator at a Claude Enterprise organization submitted this bash script for the Update Plugin Marketplace endpoint of the Claude Plugins API:

```bash
for NAME in $(cat names.txt); do
  curl https://api.anthropic.com/v1/organizations/plugin_marketplaces/$NAME \
      -H 'Content-Type: application/json' \
      -H "Authorization: Bearer $ANTHROPIC_API_KEY" \
      -d '{"default_installation_preference": "enabled"}'
done
```

**The path holds the wrong value.** The last segment is `marketplace_id`, a string ID with the prefix `marketplace_`, for example `marketplace_01HxQ3v9KpZ2mTn8RwLc4Ys7`. A name such as `engineering-tools` is not that ID.

**A required header is missing.** The script sends neither `anthropic-beta: ce-plugins-2026-09-01` nor `anthropic-version`. The beta header is accepted and optional, but a request without it must include `anthropic-version`.

**`enabled` is not a valid value.** The `PluginInstallationPreference` type allows `required`, `auto_install`, `available` or `not_available`. The choice deserves attention before a bulk run, because a default can be changed once set but cannot be removed.

**The loop has no pacing.** An organization gets 60 requests per minute, and every Plugins API request that creates, changes or deletes something draws on that same allowance.

The corrected version reads IDs and waits two seconds between calls, which leaves room for other write requests:

```bash
for MARKETPLACE_ID in $(cat ids.txt); do
  curl https://api.anthropic.com/v1/organizations/plugin_marketplaces/$MARKETPLACE_ID \
      -H 'Content-Type: application/json' \
      -H 'anthropic-version: 2026-10-21' \
      -H "Authorization: Bearer $ANTHROPIC_API_KEY" \
      -d '{"default_installation_preference": "available"}'
  sleep 2
done
```

The reviewer also confirmed eligibility, since the Plugins API is closed to Claude Platform (Claude Console) organizations and to organizations with HIPAA readiness enabled.